**`--debug` and Claude Code configuration warnings**

The `--debug` flag captures Claude Code's debug log at this path:

```text
~/.claude/debug/<session-id>.txt
```

That log is where two warnings go in a background session or when `--output-format` is `json` or `stream-json`: "has a wildcard before the rest of the command", about a too-broad `Bash` allow rule, and "Denying Bash also turns off the PowerShell tool". Claude Code writes them there in place of stderr in those modes.